**Question: Reviewing a junior's Python receiver for Managed Agents webhooks. What control flow should I expect to see?**

Look for three stages: verify, dispatch, acknowledge. The beta call `client.beta.webhooks.unwrap(...)` sits in `try`/`except`, and a raised exception produces `"invalid signature", 400`. The route then takes `data = event.data`, branches with `match data.type:`, and ends with `"", 204`.

```python
@app.route("/webhook", methods=["POST"])
def webhook():
    try:
        event = client.beta.webhooks.unwrap(
            request.get_data(as_text=True),
            headers=dict(request.headers),
        )
    except Exception:
        return "invalid signature", 400

    data = event.data
    match data.type:
        case "session.status_idled":
            session = client.beta.sessions.retrieve(data.session_id)
            notify_user(session)
        case "vault_credential.refresh_failed":
            alert_oncall(data.vault_credential_id)

    return "", 204
```

`app` is the Flask app, `client` is `anthropic.Anthropic()`, and `notify_user` and `alert_oncall` are application functions. Also check for deduplication on `event.id` ahead of the dispatch, since retries repeat that ID.